The 2025-11-25 MCP specification, a version of the Model Context Protocol specification, is the stated context for a Claude.ai deprecation. A draft announcement in Anthropic's anthropics/claude-ai-mcp repository says that Claude.ai removed its path-aware authorization server metadata fallback as part of adopting that specification. The removed fallback had applied to MCP servers that do not implement Protected Resource Metadata (PRM), and the draft dates its removal to January 8, 2026.